**Q: What exactly gets written out at `logLevel: "debug"` in `@anthropic-ai/sdk`? Just URLs and status codes, or more?**

Considerably more. At that level the Anthropic TypeScript SDK logs the HTTP requests that it sends and the responses that it receives, with their headers and most of their bodies.

```typescript
const client = new Anthropic({
  logLevel: "debug"
});
```

Redaction is limited. The SDK masks some authentication-related headers, with `x-api-key` and `authorization` as examples. That masking concerns headers, so sensitive data placed in a request body or returned in a response body might still be readable in the log.

"Most bodies" means a few are skipped: file uploads and downloads, error responses that the SDK retries, and streamed responses apart from an event that the SDK can't parse.